**Q: `documents-reader-cli` only gets `Bash(node:*)`, so I assume a prompt injection in a contract is contained. Correct?**

It isn't. The README for the Claude for Healthcare contracts skill calls this reader agent the weaker path, and knowingly so. The agent needs a shell to reach the engine, and scoping it to `Bash(node:*)` means that a `curl` or `rm` planted in a poisoned contract is refused. It also has no ToolSearch, so it cannot go looking for another server. However, `node -e` can run anything, so the scoping raises the cost of an injection without containing one. The README recommends the MCP path when it is available.